**`TUNNEL_ID`: the create-or-attach switch**

`TUNNEL_ID` acts as a switch for the setup component that provisions MCP tunnels on Claude Platform (research preview). Given a `tnl_...` value recorded from the Claude Console, setup attaches to that existing tunnel. Left unset, the variable causes setup to create a tunnel. The unset option applies only to programmatic access, where the host authenticates through Workload Identity Federation. Manual provisioning has no equivalent, because it always begins with a tunnel created in the Console.

```bash
# export TUNNEL_ID=tnl_...   # set to attach to an existing tunnel
```